**A directory listing from the MCP server shows a new file in a skill my host has loaded. It's from the same server, so I can read it and hand it to the model, right?**

No. Under SEP-2640, the MCP Skills Extension (Final, created 2026-04-23), your host acts on a skill under the entry it holds, and that entry's `resources` manifest lists the skill's files. If `resources/directory/read` shows a child that the manifest lacks, the server added it after you obtained the entry. While acting under that entry, the host MUST NOT read the file and MUST NOT surface it to the model as one of the skill's files.

An unlisted file counts as a verification failure, exactly like a digest mismatch. It becomes readable only after you refresh the entry with `skills/get`.